**Q: I spotted something called OKX-Global-ATK-Simple while browsing plugins. What is it, and can I use it with Claude?**

Yes, you can. OKX-Global-ATK-Simple is a plugin listed in the Claude marketplace, and its listing page carries an "Add to Claude" button for connecting it. The listing sums up its coverage in one line: "Crypto markets, smart money, news and portfolio data." The plugin supplies a connector to OKX, a crypto exchange, and through it Claude can look up market data, follow signals from top traders (the "smart money" part), scan news, and view your own OKX portfolio. The access it grants to the exchange is read-only.